`scope_id` is a filter on the List operation of the Claude Platform Files API. With it, the results contain only the files that a given Claude Managed Agents session wrote to `/mnt/session/outputs/`. Leaving it off makes List return all files uploaded to the account. It appears as a query parameter in `GET /v1/files?scope_id=...`, and as an SDK argument, shown here in TypeScript:

```ts
await client.beta.files.list({ scope_id, betas: ["managed-agents-2026-04-01"] });
```